**`await foreach` in C# and `runner.All(ctx)` in Go**

`await foreach` and `runner.All(ctx)` are the documented ways to iterate over a tool runner's messages in the Claude C# and Go SDKs. A tool runner is the beta helper that executes tools and handles the request/response cycle. C# loops directly on the runner object. Go ranges over `All`, given a context, and receives a message and an error per pass, so `err` is tested every time.

```csharp
await foreach (var message in runner)
{
    Console.WriteLine(message);
}
```

```go
for message, err := range runner.All(ctx) {
	if err != nil {
		log.Fatal(err)
	}
	fmt.Println(message)
}
```